Structured outputs schema rules describes an order of properties, under Property ordering, and a process called Schema compilation, and both are written for models later than Claude 5.5. The single exception is the 429 error, which applies to every model. Claude Mythos Preview and models numbered 5.5 or lower have their own ordering behavior: Claude writes properties in the order that the schema lists them, whether they're required or optional.